Append-only forms let a Claude API application make most `system` or `tools` changes while keeping the cached prefix. A mid-conversation system message, which is a `role: "system"` message inside `messages`, replaces an edit to `system`. `tool_addition` and `tool_removal` blocks replace an edit to `tools`. A turn-scoped reminder, set with `clear_at`, carries text that should not persist. Availability of each form varies by model, so check support before relying on one.